A travel company with no Legacy Zero Data Retention (ZDR) arrangement is creating a workspace for an internal itinerary-drafting tool. The creation screen shows a safeguards card, and the developer is tempted to pick it right away and fire off a test prompt.

For Enterprise Frontier Safeguards (EFS, in beta) on Claude Platform on AWS, organizations without Legacy ZDR hold off on both. The order is:

1. Create the workspace on the Workspaces page of the Claude Console, leaving the **Enterprise Frontier Safeguards** card unselected.
2. Add the storage bucket.
3. Turn on EFS for the workspace.
4. Check the setup.

The card stays unselected at first because it needs the bucket, which is added after the workspace exists. No requests should go to the workspace until EFS is on for it. Organizations with Legacy ZDR follow a different order, adding the bucket first.